A man wants a birthday present for his niece, who has just started running, but he has no specific item in mind and would rather see options than read a list of names. With the Shopping by Supraise plugin added to Claude, he can ask for either a particular product or a gift idea. Claude then shows real products from a single search, laid out as product cards directly in the chat. Each card carries photos, the price from each seller, ratings and a short summary. He can weigh one seller's price against another's and check how each item is rated while staying in the conversation.